**Slack's own identifiers for a channel under another workspace**

Slack's own identifiers for a channel under another workspace have a place in the read-only `sources` data of a Claude Tag Slack channel managed with the beta Anthropic Terraform provider. They are grouped in a nested attribute called `slack` and are not plain Strings on the level itself. The level that holds this attribute is `slack_grid_channel`, present under `sources.enabled`, `sources.environment_id` and `sources.guest_policy` of the `anthropic_beta_claude_tag_slack_channel` resource, for example:

```text
sources.guest_policy.slack_grid_channel.slack
```